**Q: Do I need two separate Claude agents, one that's fully automatic and one that lets the user approve things along the way?**

One agent with reasonably abstract tools, meaning general tools that Claude can combine, can work both ways. Claude Academy's course on Claude with Google Cloud's Vertex AI shows a social media video agent with `bash` (FFMPEG access), `generate_image`, `text_to_speech` and `post_media`. Told "Create and post a video on Python programming," it handles everything automatically. Told "I want you to make a video on Python, but first I want to pick out an initial image for the video," it can generate a sample image, show it to the user for approval, and create the video once the user confirms.